Before an investment committee meeting, a hedge fund analyst is asked what a good, ordinary or bad quarter would look like for a position. The `earnings-preview` skill in Anthropic's anthropics/financial-services repository tells Claude to build three scenarios with stock price implications, laid out in this table:

| Scenario | Revenue | EPS | Key Driver | Stock Reaction |
|---|---|---|---|---|
| Bull | | | | |
| Base | | | | |
| Bear | | | | |

Bull is the optimistic case, bear the pessimistic one, and base lies between them. EPS is earnings per share. For every scenario the skill asks three further questions: what would need to happen operationally, what management commentary would signal it, and how the stock has moved historically on similar prints, meaning comparable past earnings reports. This Scenario Analysis is the third step of the skill's workflow.